A wedding photographer named Tomás is building a booking tool for other photographers. His roadmap has twenty items, and he wonders how many must be finished before anyone sees it.

According to Anthropic's "The Founder's Playbook: Building an AI-Native Startup," far fewer than twenty. The guide gives the founder's first goal at the minimum viable product (MVP) stage as translating a validated problem into a working product that real users will actually use. That product is not the full version with every roadmap feature. It is "the smallest, most focused iteration of your idea" that puts a real solution in front of real users.

The purpose is to generate real evidence of product-market fit, meaning proof that an identifiable group values the product enough to return, pay or refer others. Tomás would keep only the items needed for photographers to use the tool and for that evidence to appear.